**We use Sessions in one OpenAI Agents SDK service and `conversation_id` in another. I'd like both to keep their conversation history after moving to the Claude Agent SDK. Is there one replacement or two?**

There are two, one for each mechanism. The OpenAI Agents SDK's Sessions are client-managed, and they map to reusing the same `ClaudeSDKClient`, the Claude Agent SDK's Python client, across turns of the conversation.

The `conversation_id` mechanism is server-managed on the OpenAI side. Its Claude Agent SDK counterpart is `resume=session_id`, which gives you durable resume. Note the change in where the state lives: `resume=session_id` is disk-backed, whereas `conversation_id` is managed by a server.